A *destination*, in Claude Platform's OpenTelemetry feature, holds two pieces of information for the Claude API: the OTLP endpoint of your observability platform and the way to authenticate with it. Once you add one, Anthropic sends traces of your organization's Claude Platform activity to the third-party provider's OTLP/HTTP endpoint that you specified, in accordance with your provider terms and access controls. Delivered data is then held outside Anthropic by the service you chose, under that service's retention and access controls.